**Five misreadings of preserved thinking signals on Claude Platform**

Preserved thinking keeps a Claude model's earlier thinking blocks usable when the reading model can read them and the preceding conversation is unedited. These five beliefs lead teams astray.

**"`model_binding_mismatch` means our harness corrupted the history."** It comes from the model check, which is separate from the check for edits. A downgrade, cheaper-model route or fallback sent the conversation to a model unable to read the earlier thinking. No `pattern` or header accompanies it. Record it as reasoning lost by routing.

**"The downgraded turn reported no edit, so we made none."** An edit that accompanies a downgrade to an older model stays unreported until the next Claude Fable 5.1 turn.

**"Compacting a history always invalidates thinking."** On-demand compaction (beta `compact-2026-09-04`, requested with `"compaction": {"type": "summarize"}`) and inline tool definitions (beta `inline-tools-2026-09-15`) add append-only forms for shapes that had none. Without the relevant beta, you measure and decide, or freeze and replay.

**"My platform supports that compaction form, so my model does."** Thinking in the kept turns stays valid on the Claude API, Claude Platform on AWS, Google Cloud Vertex AI, Microsoft Foundry and Claude in Amazon Bedrock (`bedrock-mantle`), but each platform has its own model list. Treat an unlisted model as unsupported, as with Claude Fable 5.2, Claude Mythos 5.2 and Claude Mythos 5.1 on Amazon Bedrock.

**"`capabilities.compaction` answers the question."** That Models API field, read with the beta header, says whether on-demand compaction exists for the model. It is silent on the append-only form. The models and platforms for that form are named in the Availability section at `https://platform.claude.com/docs/en/build-with-claude/compaction-thinking-blocks`.